**Client tools while a Resumable Messages turn is paused**

Client tools are tools that your application runs after Claude calls them in a `tool_use` block. Under the Resumable Messages beta on the Claude API, a turn can pause inside such a call. Don't parse an incomplete call, and don't run it. For as long as the turn keeps pausing, send each complete `tool_use` block back along with the other complete blocks, and attach no `tool_result` to it.